**Failing the request when thinking history was edited**

To have the Claude API refuse a request outright, rather than continue, when a Claude Sonnet 5.5 thinking block is resent after the system prompt, `tools` array or an earlier message changed, use the strict mismatch setting. It is a beta control: send the `thinking-binding-controls-2026-08-01` header and give `thinking.block_binding.prefix_mismatch_behavior` the value `"error"`. The alternative value, `"drop_block"`, discards the block instead. In the Python SDK the rejection can be caught as `anthropic.BadRequestError`; `edited_history` below is a message list with an altered earlier turn.

```python
try:
    client.beta.messages.create(
        model="claude-sonnet-5-5",
        max_tokens=16000,
        thinking={"type": "adaptive",
                  "block_binding": {"prefix_mismatch_behavior": "error"}},
        tools=tools,
        betas=["thinking-binding-controls-2026-08-01"],
        messages=edited_history,
    )
except anthropic.BadRequestError as e:
    print(e)
```